Agentic coding on Claude Haiku 5.5 does not need a special starting level: like most work on this model, it begins at `medium`, the default. A move to `high` fits when instructions must be followed strictly, when an agent task runs longer, or when the job is knowledge work. Claude Haiku 5.5 serves latency-sensitive, high-volume uses such as routing, extraction and classification, and these two values are among the five that its effort parameter, `output_config.effort`, accepts.